Up to 1,000 rows per minute is the rate claimed for AI processing that goes through a Google Sheets spreadsheet row by row, in bulk, on jobs such as translating content or scoring leads. The number is a maximum, and it appears in the Claude marketplace listing for Autosheet, the plugin through which Claude runs a specialized spreadsheet agent.